Twenty-six percent on the short job and 21% on the long one is what Anthropic saved on a Claude Sonnet 5 triage agent without changing its prompt caching, which was on both before and after. In dollars, the 20-issue run dropped to $0.42 USD from $0.57 USD, and the long run dropped to $1.09 USD from $1.38 USD, averaged over three runs on August 19, 2026. The change responsible was input trimming, the measurement's name for turning on image resizing together with tool search.